# Listeners in the email-agent demo

The email-agent demo in Anthropic's claude-agent-sdk-demos repository lets a developer extend the agent with listeners. A listener is an event-driven TypeScript script. It monitors for one kind of event, such as an incoming email, and executes custom logic when the conditions it checks are met.

Listeners serve five purposes. They can proactively watch for important mail, such as urgent messages from a boss. They can respond to events automatically, for instance by archiving newsletters or sending notifications. They can build custom workflows that email patterns trigger, run time-based actions such as a daily summary, and apply complex conditional logic to how email is handled.

Every listener occupies its own file under `agent/custom_scripts/listeners/`, and the types that all listeners share sit one level up in `agent/custom_scripts/types.ts`:

```
agent/custom_scripts/
├── listeners/
│   ├── boss-urgent-watcher.ts
│   ├── daily-summary.ts
│   ├── package-tracking.ts
│   └── auto-archive-newsletters.ts
└── types.ts
```

Because of that layout, a listener brings in the shared types with a relative import:

```typescript
import type { ListenerConfig, Email, ListenerContext } from "../types";
```

Two exports are mandatory in each file. The first, `config`, is the listener's configuration and has the type `ListenerConfig`. The second, `handler`, is an async function that executes when the listener is triggered. The `ListenerModule` interface captures this contract:

```typescript
export interface ListenerModule {
  config: ListenerConfig;
  handler: (data: any, context: ListenerContext) => Promise<void>;
}
```

The handler's first argument carries the event data, and its second is the `ListenerContext`, the object whose methods the handler calls to take action.